`revocation_reason` is a field of the `claude_plugin_security_scan_override_updated` activity in the Claude Compliance API, which tracks allowances of plugin versions over their security scan verdicts. It is `admin` when an administrator revoked the allowance. It is `superseded` when the system revoked it because a newer completed scan replaced the allowed one or the allowed scan was no longer on record. It is `unspecified` when the event records an allowance. The system writes a `superseded` revocation only when an administrator next allows or revokes on that version, so the event may arrive long after the allowance stopped applying, or never.